A mobile game studio generates quest data as JSON with the Claude API, and its build script retries every failed call five times. Some failures clear up later. One never does.

Structured outputs, which fit Claude's JSON to a schema, can produce two kinds of error here, and they call for different handling. A 400 error on the schema means the API rejected it. Remove the unsupported features and any nonstandard keyword that the error names. Most SDK helpers can transform a schema that uses unsupported constraints.

A 429 or 529 error that arrives before Claude runs is different. The API can return these while it compiles a JSON output schema, and the response to them is to retry later. The build script should therefore stop on the 400 and show the message to the developer, and schedule a later attempt for a 429 or 529.